**How `/clear` affects prompt recall in Claude Code**

`/clear` starts a new session in Claude Code, and that changes the order of Up-arrow recall, which steps through prompts you typed earlier. After the command runs, recall lists the new session's prompts first, followed by prompts from earlier sessions. The command does not destroy the previous session's conversation; that conversation is preserved and can be resumed.